**`document`, `image` and `container_upload`: content blocks for uploaded files**

Three content block types in the Claude Messages API can reference a file uploaded through the Files API, and each one covers particular file types.

- `document` takes PDFs (`application/pdf`) and plain text (`text/plain`) for text analysis and processing.
- `image` takes `image/jpeg`, `image/png`, `image/gif` and `image/webp` files for image analysis and visual tasks.
- `container_upload` takes datasets and other files, whose MIME type varies, and sends them to the code execution tool for data analysis and visualization.